**Empty output with a token-limit stop: is that a bug?**

*As I understand it, `max_tokens` as a stop reason means I received that many tokens of text. My structured output came back blank with that reason. Those can't both be true, can they?*

They can. A Claude structured outputs response with `stop_reason: "max_tokens"` can stop before it reaches the limit, and its output might be short, empty, or incomplete and not match your schema.

The visible JSON isn't the only thing counted. Thinking tokens count toward `max_tokens`, and thinking is on by default for many models. Output that the response doesn't return can count toward it too. Skip parsing, then retry with a higher `max_tokens` that leaves room for about twice the output you expect, thinking included.